Where do the instructions go? A developer building a library's reading-recommendation helper has a system prompt, a chosen model and a catalog tool, and has been putting them at the top level of the request that starts each patron's conversation.

In Claude Managed Agents those settings belong to the agent, a persisted config, and a session is a run that references it. `model`, `system`, `tools`, `mcp_servers` and `skills` are top-level fields of `POST /v1/agents`, which is `agents.create()` in the SDKs. They are not top-level fields of `sessions.create()`, whose body points at the agent:

```json
{"agent": "agent_abc123"}
```

When librarians later ask for a warmer tone, the developer sends the revised config to `POST /v1/agents/{id}` and doesn't create a second agent. An agent managed with `ant apply` is the exception: edit its file and re-run, since outside updates make the next `ant apply` refuse to run.